**Q: My tau2-bench sweep finished and I've got three PNGs plus an HTML file. I'm guessing the HTML is the one to look at and works without the images next to it. Is that so?**

That's correct. In the tau2-bench sweep of the eval-audit-and-sweep skill, from Anthropic's "Picking the Right Model" workshop, `sweep_report.html` is self-contained: it holds a data table, and the three plots are inlined in it as base64. The skill names it as the deliverable to point the user at. The separate plots, `sweep_tokens.png`, `sweep_cost.png` and `sweep_latency.png`, are meant for embedding elsewhere.